An infrastructure engineer at a weather-alert service already maintains a client for tamper-evident logs and would rather reuse it than reverse-engineer a new format. She wonders whether the data Anthropic serves about access events follows any public standard.

It follows two. The Access Transparency transparency log (beta, for eligible customers, read through the Compliance API) uses C2SP tlog-tiles (https://c2sp.org/tlog-tiles) and C2SP signed note (https://c2sp.org/signed-note) as the wire formats for its tiles, entry bundles and checkpoints. Tiles are static, cacheable blocks of hashes and entries. A checkpoint is the signed statement committing to every entry so far.

If her tlog-tiles client supports ECDSA note keys, it can compute inclusion and consistency proofs from hash tiles. A generic client needs a thin wrapper that sends the `x-api-key` and `anthropic-version` headers, plus the `organization_id` parameter for a parent-organization key. Endpoints and response shapes can change during the beta.